Giving a Claude Enterprise group a shared monthly amount and a per-person cap happens in one step, from the group's row in the spend limits table. That table is on the "By group/tier" tab under Spend limits in Organization settings > Usage, and the row's menu contains "Edit limits." The per-person cap is Member monthly limit, accepted with "Use" or typed in; too low a value for the shared amount triggers a warning that offers to raise it. The shared amount is Pooled monthly budget (beta), where "Set amount" fills in an editable suggestion from recent usage. "Save" applies both.